To resume a stopped Claude Messages API turn with a resumption token, an application needs a model on the supported list. The only Haiku model there is `claude-haiku-5-5`. The Sonnet choices are `claude-sonnet-5`, `claude-sonnet-5-5` and `claude-sonnet-5-6`, and the Opus choices are `claude-opus-4-8`, `claude-opus-5`, `claude-opus-5-5` and `claude-opus-5-6`. Also listed are `claude-mythos-5`, `claude-mythos-5-1`, `claude-mythos-5-2`, `claude-fable-5`, `claude-fable-5-1` and `claude-fable-5-2`. These are the models supported by the beta feature called Resumable Messages.